The `manifest_version` field of a `PluginVersion` object in the Claude Plugins API normally reflects the plugin manifest's `version`, with two special cases. For a plugin synchronized from a repository, the `version` of its `marketplace.json` entry can take the place of the manifest's value. For a version stored before claude.ai began recording the field in August 2026, it is null. The Plugins API is limited to Claude Enterprise organizations and excludes Claude Console and HIPAA-readiness organizations.